**From 1.7x to 7.3x: what an uncached Claude task costs**

Running uncached cost a Claude Sonnet 5.5 bug-triage agent 7.3 times as much per task in Anthropic's measurements, yet Claude Haiku 5.5 on short Claude Managed Agents sessions paid only 1.7 times as much. SWE-bench Pro fell in between, with Claude Sonnet 5.5 at 3.1 times and Claude Opus 5.5 at 3.3 times; all models were at default effort. Turn count affects the size of the gap: a shorter loop re-reads less context, leaving less for prompt caching to discount.